**Where `advisor` goes in an agent definition**

`"advisor": {"type": "enabled", "model": "<model id>"}` sits directly in the `multiagent` block of a Claude Managed Agents (beta) agent. It is a setting of its own and never an entry in a `predefined_agents` list. Enabling it gives the primary thread, where the session's agent reports activity, a model to consult mid-turn. Only that thread can consult it, and advisor models are not available on Amazon Bedrock.

```json
{
  "multiagent": {
    "type": "multiagent_20261001",
    "advisor": { "type": "enabled", "model": "<model id>" }
  }
}
```